To start a repeating agent loop in an open Claude Code session, a user supplies a prompt and can add two controls. One caps the number of passes: `--max-iterations <n>` ends the loop after N iterations, and without it the count is unlimited by default. The other, `--completion-promise <text>`, names the phrase that signals the work is finished.

```bash
/ralph-loop "<prompt>" --max-iterations <n> --completion-promise "<text>"
```

Both options belong to `/ralph-loop`, a command provided by Anthropic's Ralph Loop plugin.